API errors raised during a streamed Claude request in Python pass straight through the retry logic written for bad tool JSON. The reason is the exception type: errors from the API belong to classes other than the one being caught, so they travel up to the caller without a second attempt from that handler. What the handler does catch is tool JSON that the SDK failed to parse, and the clause that does so is `except ValueError` around `client.messages.stream(...)`.